**Q: Where does the deposition prep skill stop and the lawyer take over?**

The `/deposition-prep` skill in the litigation-legal plugin, published in Anthropic's claude-for-legal repository, names three things it does not do. First, it doesn't take the deposition: "The outline is a map; the attorney drives." Second, it doesn't predict what the witness will say. It prepares for likely answers, but witnesses surprise. Third, it doesn't decide what to ask on the fly, since follow-up questions are the attorney's judgment in the room. Its role is to build the outline from the documents and the case theory.